**Where Claude's notes between tool calls are available**

Developers who want to display Claude's short notes before tool calls can do so in beta on Microsoft Foundry, on Google Cloud (Claude Models, whether Google managed or Anthropic managed), on Claude Platform on AWS, on Amazon Bedrock and on the Claude API itself, using a supported model such as `claude-sonnet-5-6`. ZDR eligibility covers the feature, though Covered Models carry restrictions. A bedrock-runtime request names the beta inside its body, in the `anthropic_beta` array. The feature is progress updates, and its beta value is `thinking-display-updates-2026-08-18`.